Beekeepers log hive inspections through an assistant hosted on Claude Platform on AWS. After a swarm is reported, its developer pastes "NEW RULE:" text into the user's message, which means an operator rule arrives as ordinary user text. She wants a proper replacement and hasn't decided between the Messages API and Managed Agents.

Mid-conversation system messages deliver such a rule as a system instruction at the point where it starts to apply. The API choice does not narrow her model options, because Claude Platform on AWS lists the same ten models for both: Claude Fable 5.2, 5.1 and 5, Claude Opus 5.6, 5.5, 5 and 4.8, Claude Sonnet 5.6 and 5.5, and Claude Haiku 5.5.

Only the mechanics differ. With the Messages API she appends a message with `role` `"system"` to `messages`. With Managed Agents she sends a `system.message` event, which applies to that turn and all later turns.